Helen's firm is midway through setting up its tools, and she isn't sure her portfolio system is linked yet. Her client arrives tomorrow and she needs the brief regardless.

The `pre-meeting` skill in Anthropic's Claude for Financial Advisors plugin follows the Connector Placeholder Convention, defined in the plugin's onboarding skill. Claude looks for a system's tools before assuming it isn't connected, and doesn't guess a prefix like `mcp__orion__*`, because real connector tool names use opaque prefixes. If the tools are missing, it says:

"This is where I'd pull [data] from [system], but it isn't connected in this session. You can connect it from your connector settings"

Claude then offers a manual fallback (paste, upload an export, or skip) and keeps going, so Helen could upload an export. The custodian and the research platform are exceptions: when unconnected, they are omitted and nothing is pasted in their place.